`computer-use` became a reserved skill name in Claude Code 2.1.332 (November 25, 2026) on Macs that have computer use turned on. On those Macs, a user's own skill or command with that name stops loading, and a start-up notice says to rename it. The same release updated computer use on macOS to newer safety rules, so some actions are refused and typing can be slower.